On her first morning at a logistics company, Hana clones a repository with hundreds of folders and has no idea where anything lives. Opening files one at a time gets her nowhere. Claude Code can give her a quick map of the structure. She moves into the project's root directory, replacing `/path/to/project` with the real path, and starts Claude Code:

```bash
cd /path/to/project
claude
```

Her first request is for the high-level picture:

```text
give me an overview of this codebase
```

With the overview in hand, she digs into specific components through follow-up prompts, sent one at a time:

```text
explain the main architecture patterns used here
```

```text
what are the key data models?
```

```text
how is authentication handled?
```